Two features of a home-renovation estimator are being upgraded in the same sprint. The part that chats with homeowners moves to Claude Sonnet 5.6, and the part that drafts full project quotes moves to Claude Opus 5.6. Seeing 5.6 on both, the developer filed one task and linked one document to it.

The shared version number does not mean a shared guide. Claude Platform covers these two targets in separate documents, so the task needs two links. For the homeowner chat, she follows the "Claude Sonnet 5.6 migration guide." For the quote drafter, she follows the "Claude Opus 5.6 migration guide." Each explains moving to its model from previous Claude versions, and both appear as distinct entries on the "Migration guides" page. She splits the task in two and attaches the right title to each half.